**Q: I'm new to Claude Managed Agents. How do I create a sub-agent? I can't find a special "sub-agent" type.**

A sub-agent doesn't need its own type. The research-desk workshop in Anthropic's cwc-workshops GitHub repository teaches that a sub-agent is simply another agent, listed on the agent that coordinates it. Act 2, "Staff the desk", has you write this in the stub `TODO(workshop-3)` in `src/lib/provision.ts`, which defines the filing analyst. You give the analyst a multiagent coordinator roster made of the two specialist agents (a financials extractor and a risk analyst) plus one more entry:

```ts
{ type: "self" }
```

The same stub also attaches the edgartools skill, the desk's manual for pulling SEC data, to the analyst.